**Silence, then a burst of deltas during a Claude tool call. Is my proxy buffering?**

*Text flows smoothly, but once a tool call starts I get a long gap followed by a pile of events. I've been blaming our network layer.*

That pattern matches the Claude API's default behavior. In a Messages stream, the API buffers each key and value of a tool's `input` until it is complete, so there might be delays between events while the model generates a value. When the key and value are done, the API emits them as multiple `content_block_delta` events holding chunked partial JSON, which is the burst you see. Tool use also supports fine-grained streaming for parameter values, enabled on individual tools with `eager_input_streaming`.